A line like "Use the bigquery_schema tool" in an Agent Skill's `SKILL.md` leaves out the server that hosts the tool. Claude may be unable to find it, particularly in a setup offering several MCP (Model Context Protocol) servers, and the outcome can be a "tool not found" error. Adding the server prefix is the fix:

```markdown
Use the BigQuery:bigquery_schema tool to retrieve table schemas.
```

A reference written this way, server first and tool second, is called a fully qualified tool name.